**Do I really have to page through the whole run list to look up one deployment run?**

No. Claude Managed Agents (beta) lets you retrieve a single deployment run, the record of one trigger attempt, by its `drun_` ID. Over raw HTTP, call `GET /v1/deployment_runs/{deployment_run_id}`. The Python SDK equivalent is:

```python
run = client.beta.deployment_runs.retrieve(run_id)
```

If you handle webhooks, the ID is already in the payload: a `deployment_run.*` event carries it as `data.deployment_run_id`, which you can pass straight to `retrieve`. Those webhook events are sent for scheduled runs only, and manual runs don't emit them.